A study app lets students upload their own class material and ask questions about it. The developer, Aisha, sees lecture notes with no headings, pasted code and half-finished outlines, and she cannot predict what will arrive next. She needs one splitting method that handles all of it.

For a RAG (Retrieval Augmented Generation) pipeline like hers, character-based chunking is the most reliable fallback, because it works with any document type. The Claude Academy course "Claude with Amazon Bedrock" calls it often the safest bet for user-uploaded documents with no formatting guarantees.

The method cuts text by character count, so it needs neither headers nor clean sentences. The course's Python function is `chunk_by_char(text, chunk_size=150, chunk_overlap=20)`. Aisha should expect some words to be cut off, and she can rely on the overlap between neighboring chunks to preserve context at the boundaries.